**We set up our claude.ai MCP tunnel early on and haven't upgraded to 3.0.0. The stored domain is wrong. Can we run the standard Claude Enterprise fix anyway?**

First find out whether it's a research preview tunnel. Any one of these signs on its page means it is: a **Beta** badge, a **Beta token**, or no **Connect tokens** section.

For a research preview tunnel, the steps for correcting a wrong domain or ID apply only on release 3.0.0 or later, so your older release is excluded. You have two routes: follow the process for upgrading from research preview, or contact your Anthropic account team.